A person who finds a model safety issue while using Claude, such as a jailbreak, can tell Anthropic about it on HackerOne. The program Anthropic has there for this purpose is named the Model Safety Disclosure Program. Submissions earn no monetary reward, and reporters should look over the program's policy on scope and report contents before sending anything in.